After each update of the Zoom Meeting SDK for Android, custom UI flows should be validated, because they are more likely to break than the default UI. That warning comes from the Android versioning and compatibility reference in the Meeting SDK skill of the Zoom plugin, a Claude plugin for planning, building and debugging Zoom integrations in the anthropics/knowledge-work-plugins repository.